**I thought `versions.retrieve` would hand me the contents of a plugin version, and that I should give it the plugin ID. What am I getting wrong?**

Two things. In the Anthropic TypeScript SDK (beta namespace), the content of an organization plugin's version comes from `download`, and both methods take the version as their positional argument:

```ts
client.beta.organization.plugins.versions.retrieve(version, { ...params })
// -> BetaPluginVersion

client.beta.organization.plugins.versions.download(version, { ...params })
// -> Response
```

`retrieve` sends GET /v1/organizations/plugins/{plugin_id}/versions/{version} and returns a `BetaPluginVersion` object. `download` sends GET /v1/organizations/plugins/{plugin_id}/versions/{version}/content and returns a `Response` with the version's content. The plugin ID appears in both URLs, but it is not the first argument of either call.